To get a full map of an accounting plugin's operations when they are loaded on demand, a user can put a plain question to the agent: "what can you do?" This advice appears on a Claude marketplace page for a plugin that, by its listing's count, has 358 reachable operations and lists only 3 meta-tools. The plugin whose listing recommends that question is Jaz Accounting.